**Our vault holds dozens of keys. Does Claude's customer-managed encryption mean Anthropic gets a role on all of them?**

No. For customer-managed encryption keys (CMEK) with Azure Key Vault, you scope the assignment to the one key that Claude will use, not to the vault. The role is "Key Vault Crypto Service Encryption User", and the assignee is Anthropic's service principal, `anthropic-cmek-client-us`:

```bash
VAULT_ID=$(az keyvault show --name <your-vault-name> --query id -o tsv)

az role assignment create \
  --role "Key Vault Crypto Service Encryption User" \
  --assignee-object-id <sp-object-id> \
  --assignee-principal-type ServicePrincipal \
  --scope "${VAULT_ID}/keys/<your-key-name>"
```

The `/keys/<your-key-name>` suffix is what narrows the scope. For `<sp-object-id>`, use the `id` value returned when you created the service principal with `az ad sp create --id 8635ae1a-3e5d-44e8-a4ed-e0f614466f87`. With this role, Anthropic's application can read the key's metadata and use the key to wrap and unwrap other keys.